Two measures together help a financial firm judge whether its Claude pilot is working, Anthropic says. One compares the team's cycle time on the pilot job before Claude and after it, capturing time saved. The other counts how frequently a draft from Claude is kept with no meaningful rewrite. The criteria are set in advance and applied while champion teams use real data in real workflows, which is the Pilot phase, Phase 2 of the Claude adoption roadmap in "Claude for the financial industry."